# Design note: who enforces `allowedWorkspaceFolders` in a Claude Desktop SSH remote session

## Normal path

With `allowedWorkspaceFolders` set, Claude Desktop examines every file read, search, and edit before it takes place. The Claude Code engine runs on the SSH host, so it depends on an answer from the app. If the app is disconnected and the engine doesn't check the path itself, the call waits up to 10 minutes and then fails.

## Fallback path

An engine on a Linux or macOS host can take over the check after about 10 seconds without an answer. It must have been started by Claude Desktop 6.6395.0 or later, and it compares the path with the list that was in force at the time it started.

| Call | Result of the engine's own check |
| - | - |
| Inside the allowed folders | Goes on, subject to the read-only entries and the session's permission mode |
| Outside the allowed folders | Fails |
| An edit outside the worktree, in a session that runs in its own git worktree | Fails |

## When the list changes

Editing the list or its read-only entries does not update a live session. Running sessions stay on the old list, even with Claude Desktop connected, until the app starts a new engine for them. An administrator can end the old engine by hand.

The fallback is withdrawn where the app can deliver the message. After Claude Desktop has read the change, it tells the engines it can reach to stop checking paths themselves. An engine that hasn't received this instruction, such as one whose app is disconnected, continues its own checks against the old list.